"It saved fine, so why does every run get refused?" asks the head of IT at a ski resort. She is an administrator on the resort's self-hosted Claude Managed Agents server, and she signed in as herself to schedule a dawn agent that writes the lift-status bulletin using a skill built by a colleague.

The credential used to create a scheduled deployment sets what its runs can reach. With a person's sign-in, runs act as that person but with only the default access of the `user` role, even when the person is an administrator. If the runs need another person's subagent, skill, or memory store, the server saves the scheduled deployment and then refuses every run.

She can rely on resources within her `user`-level access, or create the deployment with the server API key, whose runs have an administrator's access.